**Blank screen with the anatomogram SVGs in my Claude-built app. Why?**

The SVGs in `@ebi-gene-expression-group/anatomogram` give every element this default style, which makes the drawings invisible:

```
fill:none;stroke:none
```

Tell Claude two things in your prompt. First, once the SVGs have loaded, it should apply default fills and strokes before any other styling. Second, it should remove the `visibility:hidden` attribute in JavaScript. Putting both instructions in your opening prompt matters, because without a note about the invisible defaults Claude writes working code that shows nothing on screen and then needs several iterations to diagnose the cause.